On January 15, 2025, a survey-analysis company pushed a pile of free-text answers through Claude as batch work. The developer now wants to see at which hours that work consumed tokens, without other models or non-batch traffic mixed in.

Filters on the legacy Usage and Cost API's usage endpoint isolate it:

```bash
curl "https://api.anthropic.com/v1/organizations/usage_report/messages?\
starting_at=2025-01-15T00:00:00Z&\
ending_at=2025-01-15T23:59:59Z&\
models[]=claude-opus-5-6&\
service_tiers[]=batch&\
context_window[]=0-200k&\
bucket_width=1h" \
  -H "anthropic-version: 2026-10-21" \
  -H "x-api-key: $ANTHROPIC_ADMIN_KEY"
```

The timestamps span the single day. `models[]=claude-opus-5-6` keeps one model, `service_tiers[]=batch` keeps the batch service tier, and `context_window[]=0-200k` restricts the context window. With `bucket_width=1h`, usage is aggregated hourly, and the default limit of 24 buckets fits one day. The endpoint serves Claude Console organizations and needs an Admin API credential; new integrations belong on the beta Usage and Cost Analytics API.